**How does the webhook incident in the On-Call Kit's deploy-rollout file end? Do they add any monitoring?**

They add a starter alert on feed silence. In the fictional incident INC-142, described in the deploy-rollout triage reference of Anthropic's On-Call Kit (anthropics/oncall-kit), the channel that announces deploys went quiet while deploys kept landing. No alert existed for that condition, and a human only noticed six days in by asking why the feed was so quiet. After the fix was verified with a real deploy, the responders created an alert that fires when the feed is silent for more than 24 hours while deploys are still landing. The stated aim is that the next regression is "caught by a rule, not a bored human."